**Q: First Claude API call ever. Do I open the `messages` list with a system entry that describes the assistant's persona?**

No, a `role: "system"` message cannot be `messages[0]`. The initial system prompt belongs in the request's top-level `system` field:

```json
"system": [{"type": "text", "text": "You are a concise travel assistant."}],
"messages": [
  {"role": "user", "content": "..."}
]
```

System-role entries inside `messages[]` serve a different purpose: operator instructions that your application adds mid-conversation. They must follow a user message (or an assistant message ending in server-tool use), and they exist only on supporting models and platforms, such as Claude Opus 4.8 or Claude Sonnet 5.5. Claude Sonnet 5 isn't one of them. Even on a supporting model, the first position is off limits.